A support team lead asks for a chart of the most common ticket subjects, which were typed by customers and retrieved from another system. He wonders how such text should reach the plotting script, since nobody has checked what characters it contains.

Among its listed gotchas, the graphing skill in the claude-tag-data-viz plugin (GitHub repository anthropics/claude-tag-plugins) gives Claude a firm instruction: "Retrieved labels and values: load them from a file. Never retype them into a shell command, where the shell can run them." The danger is that text placed inside a command line can be executed by the shell. The ticket subjects and their counts therefore belong in a file that the chart script loads, and the shell command that runs the script contains none of them.